An architecture firm has a few hundred job numbers in its accounting export. Office administrator Kenji, an Owner in the firm's Claude organization, wants staff to pick from that list instead of typing numbers their own way.

Project tags, in beta on Claude Enterprise plans, support a fixed list. When creating the tag, which is the reporting category, Kenji selects "Predefined values only" under Allowed values. Under Values he either enters one value per line or adds a CSV file with a single column that has `value` as the header:

```
value
CC-1042
CC-1043
```

When new jobs arrive, he opens the tag on the Project tags page and clicks "Add values" or "Import CSV." The list limits what users can pick, but values aren't checked against finance systems. All users in the organization can see them, so sensitive information should be left out.